After editing his shell profile, a game developer named Dario can't tell which route his Claude Code session takes into AWS. His habit has been to print environment variables one at a time and guess from what is set.

The `/status` command inside Claude Code answers the question directly. Amazon Bedrock offers two routes to Claude models: the Invoke API, and Mantle, an endpoint that uses the native Anthropic API shape. What `/status` reports depends on which of them is in use:

- `Amazon Bedrock (Mantle)` appears on the provider line when Mantle is active.
- `Amazon Bedrock + Amazon Bedrock (Mantle)` appears when the Invoke API and Mantle are both active.

Dario connects without a gateway and meant to use both routes, by setting `CLAUDE_CODE_USE_BEDROCK=1` and `CLAUDE_CODE_USE_MANTLE=1`. The longer label is therefore the one that confirms his setup.